**A worked cost comparison for a Claude Fable upgrade**

Take a job that consumes one million input tokens, one million output tokens and one million tokens read from the prompt cache. On Claude Fable 5 the bill is $10 plus $50 plus $1, or $61 USD. The same token counts come to $8 plus $40 plus $0.20, or $48.20 USD, on Claude Fable 5.2 (`claude-fable-5-2`). Input and output are each 20 percent cheaper, and cache reads, whose price varies from model to model, are 80 percent cheaper. Actual token usage can differ after migrating, so measure cost again on real traffic.